"Join/start flow errors" is the first category in the macOS Meeting SDK troubleshooting guide of the Zoom plugin for Claude (anthropics/knowledge-work-plugins on GitHub). When joining or starting a meeting fails, the guide says to validate the signature on two points, its freshness and its role. It also says to confirm the mapping of the meeting identifier and the passcode.